Skipping tunnel creation in the Claude Console is possible when an MCP tunnel (research preview on Claude Platform) is deployed by Helm with programmatic access. The chart's setup component makes the tunnel and saves both its ID and its domain in a Kubernetes Secret named `mcp-tunnel`. Placement follows the federation rule's target workspace, which means the organization's default one if `api.wif.workspaceId` has no value. The trigger for all of this is leaving `tunnel.id` empty.